Tracking training progress in a Claude Enterprise organization comes down to two questions: who took each Claude Academy course, and who finished it. Both became answerable through the Admin API on December 21, 2026, except in organizations that have HIPAA readiness enabled, where the endpoint isn't available. For a script to pull this enrollment and completion data, it must authenticate with an Enterprise Admin API key that has the `read:academy` scope.